Claude Managed Agents has the HIPAA status "Not eligible" in Claude Platform's data handling terms. The status extends to all Managed Agents sub-features, so agent configurations, the reusable and versioned agent definitions, are covered by it along with the rest of the product. Managed Agents is in beta, and the endpoints to which the status applies are `/v1/agents`, `/v1/sessions` and `/v1/environments`.